# The local listener behind MCP OAuth sign-in in Claude Code

Signing in to a remote MCP server with OAuth requires a port on your own machine. Claude Code starts a local listener to receive the sign-in callback, and the sign-in fails if that listener cannot start. Two messages describe two different failures.

The first concerns one particular port that another process holds:

```text
OAuth callback port <port> is already in use — another process may be holding it. Run `lsof -ti:<port> -sTCP:LISTEN` to find it.
```

This collision mostly occurs with a fixed callback port, which is set through the `MCP_OAUTH_CALLBACK_PORT` variable or the `--callback-port` flag. With no fixed port, Claude Code picks one that is available. A temporary occupant can be stopped or waited out. A program that needs the port permanently calls for a different remedy: register a different redirect URI with the MCP server, then set that URI's port with `MCP_OAUTH_CALLBACK_PORT` or `--callback-port`, whichever you use.

The second message is broader:

```text
No available ports for OAuth redirect
```

Here Claude Code can't bind a local port for the listener, because something on the machine prevents it from listening on `127.0.0.1`. Security software and sandbox policies that deny local listeners are typical examples. The remedy is to check whether such software or policy blocks listening on `127.0.0.1`, and to allow Claude Code to bind a local port.

Both repairs end with the same step. Start the sign-in again, for example by selecting the server in the `/mcp` panel.